`response_type`, `code_challenge_method`, `connection_type` and `connection_auth_target` take set values in a Claude Platform OAuth (beta) pushed authorization request (PAR):

```
response_type=code
code_challenge_method=S256
connection_type=organization_shared
connection_auth_target=platform
```

With `organization_shared`, an administrator approves the connection for a whole organization. With `platform`, the connection's requests route to the owner of the OAuth app. Sign-in requests have separate rules that win wherever the two differ.